The `Param` ending, preceded by a version suffix, marks the structs for Anthropic-defined tools in the Anthropic Go SDK. `MemoryTool20250818Param` breaks down into the memory tool, version `20250818` and `Param`. In the same way, `WebFetchTool20260318Param` is web fetch at version `20260318`. Each struct is placed in a request after being wrapped in `ToolUnionParam` with its matching `Of*` field.

```go
memory := &anthropic.MemoryTool20250818Param{}
fetch := &anthropic.WebFetchTool20260318Param{}
```